Scheduled deployments, which run an agent at set times, depend on the built-in roles of a self-hosted Claude Managed Agents server. If your own authorization service replaces those roles, the feature is unavailable. Any scheduled deployments that already exist stop running, and no alert is raised. In that setup, have a scheduler such as cron start each session instead.